**Q: Our engineers use a Claude Fable 5 agent for troubleshooting. What prompt keeps it from fixing or restarting things when someone just wants a diagnosis?**

Use a boundary prompt, meaning one that states where the model's action should stop:

```text
When the user is describing a problem, asking a question, or thinking out loud rather than requesting a change, the deliverable is your assessment. Report your findings and stop. Don't apply a fix until they ask for one. Before running a command that changes system state (restarts, deletes, config edits), check that the evidence actually supports that specific action. A signal that pattern-matches to a known failure may have a different cause.
```

It sets two limits for Claude Fable 5. Fixes wait for a request, and any state-changing command needs evidence for that exact step, because a familiar symptom can come from another cause.